**Trimming whitespace and sorting blocks before replaying a Claude conversation**

*Our middleware normalizes every message: it trims strings, sorts content by type, and removes duplicates. Harmless for plain chat. Is it fine with thinking on?*

Exempt assistant turns from that middleware. The Claude API expects each assistant turn back exactly as it came, including `redacted_thinking` blocks. If a thinking block is edited, moved to another position, or dropped from a run of blocks, the request fails with this 400 `invalid_request_error`:

```text
messages.{i}.content.{j}: `thinking` or `redacted_thinking` blocks in the latest assistant message cannot be modified. These blocks must remain as they were in the original response.
```

Trimming can edit a block, sorting can reorder it, and removing duplicates can drop it. Store the content of the response untouched and replay that copy.